**Does the folder allowlist still matter after we move to Claude Enterprise?**

*We're migrating Claude Desktop off our cloud provider. I assumed every provider key is ignored once people sign in to Claude Enterprise, so `allowedWorkspaceFolders` shouldn't matter, right?*

That key is an exception. Most cloud provider keys stop applying, but `allowedWorkspaceFolders` keeps working in Claude Enterprise. It restricts which folders the migration brings over, and tasks in Claude Enterprise open without any folder that isn't on the list.

Where the list lives makes a difference. It takes effect when it's written in the policy or configuration profile itself. If only your bootstrap server sends it, Claude Enterprise never sees it until you copy it into the policy or profile.